`subscription_quantity_updated` is a Claude Compliance API activity, returned by `GET /v1/compliance/activities`, which records that the contracted subscription seat quantity was updated. It has three seat fields. `added_seats` is the number of seats added by the change. `new_quantity` is the contracted seat quantity after the change. `previous_quantity` is the contracted seat quantity before the change, and it is optional and may be null.